**Q: We use our own Entra app registration for Claude for M365. Are we still stuck with the eight attribute keys, and how would I send something like `otlp_endpoint`?**

The eight-key limit belongs to Anthropic's application. When the manifest names your registration through `graph_client_id`, you choose which keys the add-in receives. Configure each on your application as a directory extension attribute with an optional ID token claim. It reaches the add-in as `extn.<key>`, so yours arrives as `extn.otlp_endpoint`. The manifest still requires `entra_sso=1`.

An attribute value holds at most 256 characters, so longer values, such as most `access_policies` values, go through the manifest or a bootstrap endpoint. Leave credentials out of attributes. Claims also can't set `entra_sso`, `graph_client_id`, `graph_cloud`, `entra_scope`, or `gateway_auth_source`.